For three days, a museum consortium's setup tool has received `503` each time it adds a plugin to a Claude Tag Bundle, and updating a credential fails the same way. Longer waits between attempts have changed nothing.

In the Claude Tag API, which is in beta and limited to Claude Enterprise organizations, a `503` is usually temporary. One lasting cause matches this pattern, though. An organization that stores data outside the US gets a `503` whenever it does any of these in a Bundle:

- adds a repository
- adds a plugin
- adds or updates a credential
- adds or updates a domain entry

When a `503` on this kind of request doesn't clear, the developer should stop retrying and ask the Anthropic account team whether the organization stores data outside the US.